**On Vertex AI we call Claude through a regional endpoint. I figure I just set the same region as the location when we switch to Claude Models on Google Cloud (Anthropic managed)?**

That won't carry across. Vertex AI's regional endpoints have no equivalent on the Anthropic managed platform, and its multi-region endpoints don't either. The location setting, `ANTHROPIC_GOOGLE_CLOUD_LOCATION`, defaults to `global`, and you should leave it at that value. So work out why you chose that region and whether you have data-location needs before you migrate. There is a related control at the request level: setting `inference_geo: "us"` on each request gives US-only inference, at the same 1.1x multiplier as on the Claude API. It doesn't change the location, which remains `global`.